One wrong word in a quoted patent claim changes the analysis, which makes claim quotes the most common place for errors. They need verification before reliance, as do patent numbers, dates and prosecution facts, using USPTO PatentCenter / PAIR, the EPO register or the national equivalent. A result that cannot be opened should not be cited. These warnings make up the Citation verification section of the memo for `fto-triage`, the freedom-to-operate skill in the ip-legal plugin of Anthropic's claude-for-legal repository.